**I assumed a token is a token, so I hardcoded one model ID in my counting helper and reuse it for all my Claude calls. Does the model I pass to `count_tokens` matter?**

It does matter. Token counts from the Claude API's `count_tokens` endpoint (`POST /v1/messages/count_tokens`) are model-specific, so the counting request should carry the same model ID that your inference request will use. If you generate with `claude-opus-5-6`, count with `claude-opus-5-6`.

A simple fix in the Anthropic Python SDK is to make the model an argument of your helper:

```python
from anthropic import Anthropic

client = Anthropic()
def count(model: str, text: str) -> int:
    return client.messages.count_tokens(
        model=model,
        messages=[{"role": "user", "content": text}],
    ).input_tokens

print(count("claude-opus-5-6", "Summarize this changelog."))
```